`pause_turn` is the Claude API stop reason for a server-side tool loop (code execution, web search) that reached its iteration limit. Resuming takes two steps: add the paused response to `messages` as a new assistant message with no changes, then send another request. The server picks up where it left off. In Python:

```python
messages.append({"role": "assistant", "content": response.content})
response = client.messages.create(
    model="claude-opus-5-6", max_tokens=16000, messages=messages, tools=tools
)
```